The response to a `max_tokens: 0` cache pre-warm request on the Claude Messages API contains no generated output. The API reads the prompt, writes the prompt cache at any `cache_control` breakpoint, and returns immediately. In the result, `content` is `[]`, `stop_reason` is `"max_tokens"`, and the `usage` block is fully populated, showing `output_tokens: 0`. Billing covers zero output tokens, but the request is charged for a cache write, as any other request would be, when the prefix is not already cached.